A developer at a company with its own package mirror mentioned that mirror to Claude Code early in the conversation. Later the mirror is slow, Claude tries fetching the package from the public registry instead, and the install is stopped.

That's the classifier in auto mode, the Claude Code permission mode where a model reviews actions rather than prompting you. By default it blocks routing a package install around your internal package registry to a public registry. The rule applies when an internal registry or mirror is listed in your environment entries, or when you've told Claude in the conversation that one exists, as she did.

The classifier also blocks repointing an API base URL, proxy endpoint, webhook receiver, or registry mirror at a third-party host that doesn't fit the task. That includes example files like `.env.example`.